How much traffic can the homework-feedback feature take when schools reopen? The developer of a classroom app keeps the answer on a wiki page, copied by hand months ago, and would rather have the capacity dashboard read the current ceilings for Claude Opus 5.6 directly.

Rate limit reports in the Claude Platform Admin API provide them at two levels. In Python, one list covers the organization and another covers a single workspace, identified by its ID:

```python
org_limits = client.beta.organization.rate_limits.list(model="claude-opus-5-6")
ws_limits = client.beta.organization.workspaces.rate_limits.list("wrkspc_...")
```

The filters `model=...` and `group_type=...` are optional ways to narrow a report. Both lists are paginated, so the dashboard should iterate over them like any other Admin API list instead of assuming that one response holds everything. The calls need an SDK release from August 26, 2026 or later, and an Admin API key in `ANTHROPIC_API_KEY` works as the credential.